How can a script find out the limits of Claude Fable 5.2 without someone copying numbers into it by hand? The same question applies to the model's capabilities, for example when a tool has to decide whether `claude-fable-5-2` fits a given job. Claude Platform supports querying both limits and capabilities programmatically, and the interface for doing so is the Models API.